Before submitting a long prompt, a developer may want its size in tokens, for instance to decide whether some material should be trimmed first. The Claude API gained a way to calculate that total in advance on November 1, 2024. A beta header stopped being necessary for the calculation on December 17, 2024. The feature that performs it is the Token counting API.